**Is the `aws_review` retention mode global on Amazon Bedrock?**

*I already set `aws_review` in us-east-1. It's an account setting, so I figured it covers us everywhere and we can add a second Region with no extra work. Correct?*

That assumption is wrong: the account retention mode is set Region by Region. An Enterprise Frontier Safeguards (EFS) platform that serves Claude Fable models or Claude Opus 5.6 to end customers without EFS has to set the mode in each Region it uses. This command handles `us-east-1`:

```bash
aws bedrock put-account-data-retention --mode aws_review --region us-east-1
```

Before you serve those models to non-EFS end customers from the second Region, run the command again with that Region's name as the `--region` value.